**Why a new credential option is refused by the Anthropic TypeScript SDK's platform clients**

A newly added first-party credential option does not work on a platform client of the Anthropic TypeScript SDK until that client opts in. Each client lists the options it accepts and refuses those it doesn't authenticate with. Copies get the same check, since the base `withOptions` runs the constructor a second time. In anthropics/anthropic-sdk-typescript the check comes first in the constructor, is imported from `src/internal/utils/values.ts`, and is named:

```ts
rejectUnsupportedCredentials
```